**Which workloads benefit from dynamic filtering in web fetch?**

*I've run the basic Claude web fetch tool for a while and am weighing a move to a version with dynamic filtering. For what kinds of jobs does it pay off?*

Dynamic filtering, available from `web_fetch_20260209` onward, has Claude write and run code to filter what it fetched before the content enters the context window. Four kinds of work gain the most: pulling particular sections out of long documents, handling structured data found on webpages, picking the relevant information out of PDFs, and cutting token costs on large documents. It requires Claude 4.6 or later models or Claude Mythos Preview, and Microsoft Foundry deployments hosted on Azure don't offer it.